# Anatomy of a `plugin_installation_setting` response

In the Plugins API for Claude Enterprise, an installation setting governs who can use an organization-owned plugin. This Python SDK call, made with an Enterprise Admin API key holding `write:plugins`, sets one for a group:

```python
setting = client.organization.plugins.installation_settings.update(
    "rbac_group_01F3xQqQzXyWvUtSrQpOnMlK",
    plugin_id="plugin_01Hq3vX8kZcN2mB7pR4tY9wL",
    installation_preference="available",
)
```

The server answers with the setting:

```json
{
  "type": "plugin_installation_setting",
  "plugin_id": "plugin_01Hq3vX8kZcN2mB7pR4tY9wL",
  "target": { "type": "rbac_group", "rbac_group_id": "rbac_group_01F3xQqQzXyWvUtSrQpOnMlK" },
  "installation_preference": "available",
  "created_at": "2026-09-02T10:00:00Z",
  "updated_at": "2026-09-02T10:00:00Z"
}
```

**The key is a pair.** No `id` field exists. `plugin_id` and `target` together locate the setting, so code that caches settings should index them by both.

**The author is elsewhere.** Nothing in the object says who wrote it. The Activity Feed holds that information on its `plugin_installation_preference_updated` event.

**The timestamps belong to the setting.** The plugin object has an `updated_at` too, and a change of setting does not move it.

**The field name varies by SDK.** Java and PHP expose `installation_preference` as `installationPreference`; C# and Go expose it as `InstallationPreference`. The related flag `organization_installation_preference_inherited`, which tells whether the plugin inherits its marketplace's default, follows the same pattern: `organizationInstallationPreferenceInherited` in Java and PHP, `OrganizationInstallationPreferenceInherited` in C# and Go.

**The object may not arrive on the first try.** If writes for one plugin overlap, the server works through them one after another and can return `503` for some instead of applying them. That response includes `x-should-retry: true`, and resending after a second or two is safe. Issue each plugin's writes one at a time.